**Q: I just registered an OpenTelemetry collector for my organization through the Claude API. Where in the response do I find the settings for traces?**

Look at the `traces` field. In the Claude API (beta), `POST /v1/organizations/telemetry_destinations` returns a `BetaTelemetryDestination` object, and its `traces` field groups the destination's trace settings. There are four of them: `content_mode` says what the exported spans contain, `enabled` says whether the destination receives traces, `endpoint_url` is the traces URL if one was registered, and `max_content_bytes` caps the content in each span. With placeholder values, the field looks like this:

```json
"traces": {
  "content_mode": "metadata_only",
  "enabled": true,
  "endpoint_url": "endpoint_url",
  "max_content_bytes": 0
}
```